**Q: I keep looking for an `upload` method on `client.organization.plugins` in the Anthropic Python SDK. Where does publishing a new version live?**

It lives one level down, at `client.organization.plugins.versions.create`. The plugin ID is the first argument, `files` takes a list holding the archive opened in binary mode, and `release_notes` carries your description of the change:

```python
client = anthropic.Anthropic()

with open("dist/sales-toolkit.zip", "rb") as archive:
    version = client.organization.plugins.versions.create(
        "plugin_01Hq3vX8kZcN2mB7pR4tY9wL",
        files=[archive],
        release_notes="Adds the call-prep command.",
    )

print(f"id: {version.id}")
```

The call belongs to the Plugins API for Claude Enterprise organizations and needs an Enterprise Admin API key with `write:plugins`. It works on organization-owned plugins in a `manual` marketplace, and it returns the new version object.